**User IDs, muting and participant lists in the Zoom Windows Meeting SDK**

Methods such as `MuteAudio()` in the Zoom Windows Meeting SDK name their target by user ID. The architecture guide in the partner-built Zoom plugin, published in Anthropic's knowledge-work-plugins GitHub repository, notes a convention for that argument: an ID of 0 often means "self". The guide's word is "often", so it does not claim this for every method.

```cpp
audioCtrl->MuteAudio(0, true);      // Mute self
audioCtrl->MuteAudio(userId, true); // Mute specific user
```

The guide's advanced bot relies on the first form to mute itself on joining. It obtains an `IMeetingAudioController` from `meetingService->GetMeetingAudioController()`, registers a callback object with `SetEvent(new AudioEventListener())`, calls `JoinVoip()`, and finishes with `MuteAudio(0, true)`.

The second form needs an actual ID. One place where user IDs appear is the participants controller, whose `GetParticipantsList()` method returns an `IList<unsigned int>*`. `IList<T>` is the SDK's collection type. Code walks through it by asking for the size with `GetCount()` and then retrieving each element with `GetItem(i)`:

```cpp
IList<unsigned int>* participantList = participantsCtrl->GetParticipantsList();
int count = participantList->GetCount();
for (int i = 0; i < count; i++) {
    unsigned int userId = participantList->GetItem(i);
    // Use userId...
}
```

A controller method can also be refused. When one returns `SDKERR_WRONG_USAGE`, the guide gives two possible reasons: the timing of the call was wrong, or permissions were insufficient. It advises consulting the method's documentation for prerequisites, confirming the meeting state, and checking host or co-host status if the method requires it.